**The Blender connector for Claude**

The Blender connector links Claude to Blender and gives users a natural-language way into Blender's Python API and its documentation. It was built by the Blender developers. Anthropic's Claude changelog announced it as one of the new connectors for creative tools, a group that also covers software such as Ableton, Autodesk Fusion, and SketchUp, and in which each connector's function depends on the tool.